**Reusing a CLI-installed plugin in an SDK session**

A developer who already ran `/plugin install my-plugin@marketplace` in the Claude Code CLI can use that same plugin from Claude Agent SDK code. The SDK loads plugins from local paths, with `"local"` as the only accepted `type`, so the step is to supply the installation path in the `plugins` option. A path starting with `~` isn't expanded by the SDK, so give the full form. CLI-installed plugins are found under `~/.claude/plugins/`. This Python line uses a placeholder for the real location.

```python
ClaudeAgentOptions(plugins=[{"type": "local", "path": "/absolute/path/to/my-plugin"}])
```